A comics publisher translates speech bubbles with a Ruby script that shows Claude's output as it arrives. The team now wants to switch on a Claude API capability that is still in beta, and its developer is unsure where the beta names go in a streamed request.

For beta features, the Anthropic Ruby SDK has a separate entry point. The script calls `client.beta.messages.stream` in place of `client.messages.stream` and lists the beta names in `betas:`. Below, `beta_names` is an array holding the names of the betas that the feature requires.

```ruby
stream = client.beta.messages.stream(
  model: :"claude-opus-5-6",
  max_tokens: 64000,
  messages: [{ role: "user", content: "Translate into French: Look out behind you!" }],
  betas: beta_names
)

stream.text.each { |text| print(text) }
message = stream.accumulated_message
```

Both methods give the same stream helpers, so the last two lines stay as they were, in the same order.